# The Smart Embed Event Contract in the Zoom Plugin for Claude

The partner-built Zoom plugin, kept in Anthropic's knowledge-work-plugins repository on GitHub, is a Claude plugin for planning, building and debugging Zoom integrations. Among the reference files of its phone skill is the Smart Embed Event Contract. The file has four parts: the command messages of Zoom Smart Embed, the event types that Smart Embed emits, reliability notes about individual fields, and practices for security and resilience.

## Initialization and command messages

Five messages make up the core set for initialization and commands:

- `zp-init-config`
- `zp-make-call`
- `zp-input-sms`
- `zp-contact-search-response`
- `zp-contact-match-response`

## Emitted events

The contract names 12 core event types that Smart Embed emits. Seven of them concern calls:

- `zp-call-ringing-event`
- `zp-call-connected-event`
- `zp-call-ended-event`
- `zp-call-log-completed-event`
- `zp-call-recording-completed-event`
- `zp-call-voicemail-received-event`
- `zp-ai-call-summary-event`

The other five fall outside the call group:

- `zp-sms-log-event`
- `zp-save-log-event`
- `zp-notes-save-event`
- `zp-contact-search-event`
- `zp-contact-match-event`

## Reading the names

Every identifier in both lists starts with the prefix `zp-`. All 12 emitted types end in `-event`, and none of the five command messages does, so the suffix is enough to tell which list a listed name belongs to. Within the call group, six names begin with `zp-call-`. The exception is `zp-ai-call-summary-event`, which a filter matching only the `zp-call-` prefix would miss. Counting both lists together, the contract covers 17 identifiers: five messages and 12 events.